Which browser renders the page when an agent automates the web with Playwright on Anthropic-managed infrastructure? In `cloud` environments of Claude Managed Agents (beta), it is neither WebKit nor Firefox, since both are absent from the sandbox. Looking through `PATH` turns up no answer either, because the browser is kept outside it. The answer is Chromium, stored at:

```
/opt/pw-browsers/chromium
```